**Q: Our developers use the Code tab in a third-party deployment of Claude Desktop. Sandboxed commands can't see their SSH or cloud logins anymore. How do we get that back?**

That restriction arrived for third-party (3P) deployments in Claude Desktop v18.57950.2 (2026-12-09). Where Claude Code's own settings turn on the sandbox, sandboxed commands in the Code tab could no longer read saved SSH and cloud logins.

To keep access, set two keys in Claude Code's managed settings:

- `sandbox.credentials.preset` to `"none"`
- `parentSettingsBehavior` to `"merge"`

Set both of them, and note that they go in the managed settings for Claude Code.